**Client toolsets in the Claude API**

A client toolset is one entry in the request's `tools` parameter that has no `name` and declares a fixed set of member tools. The computer use tool and the browser use tool both take this form. Optional properties apply at two levels: `cache_control` and `allowed_callers` are accepted on the toolset entry itself, whereas `defer_loading` is set for each member.